**Pointing Claude Desktop at an SSH program in a Windows user's local app data**

Using an SSH program from the signed-in Windows user's local app data folder carries a risk: that user can swap the program, getting around the path setting and `sshHostAllowlist`, and the program can see SSH passwords. Claude Desktop v4.4212.0 (2026-10-29) allowed it under conditions. HKLM machine-wide policy must set a REG_SZ plain string, an administrator must set `sshTransport: system-openssh`, and Claude must not run with administrator rights, or SSH sessions do not connect. Any configuration server must repeat both values, or the device's are unused. The path starts with `%LOCALAPPDATA%\` in `sshClientPath`.